**Finding earlier sessions from Python**

An application that needs to show which sessions already exist, either for a single project or for every project, can get them from the Python Agent SDK in one synchronous call. Leaving out the project directory returns everything; supplying it through `directory` narrows the results. The function is `list_sessions()`, which comes back immediately with `SDKSessionInfo` objects carrying metadata such as `session_id` and `summary`.

```python
from claude_agent_sdk import list_sessions

everything = list_sessions()
one_project = list_sessions(directory="/path/to/project")
```